**When Siri or one of my shortcuts sends something to Claude, which model answers? I figured those routes had their own fixed model.**

They follow the Claude app's default. Claude for iOS handles those requests through the "Ask Claude" intent, available on iOS 18 and above, and the intent uses the default model you see when you open the Claude app. That holds when you run the intent by itself, for example from Siri, Spotlight search or the Share menu, and also when "Ask Claude" is an action in the Shortcuts app. To check which model will reply, open the Claude app and look at the default model shown.